At a company that makes a fleet-maintenance dashboard, a member's save is rejected on the Security posture page in claude.ai. The message says that the attestation has a comment that the page no longer shows for the organization. His plan is to refresh, click again, and then hand the job to someone more senior.

Each part of that plan either fails or carries a risk. A reload does not end this refusal, and it can apply to every member who can attest, an Owner included. The page can simply refuse the save again.

The other outcome is worse. In some cases the page does not refuse the save, and saving the attestation again can then delete the comment without showing it first. He should not retry or ask a colleague to retry. Contacting the Anthropic account team is the step to take.